An IT operations lead runs an internal service that provisions Zoom resources on request. She needs to know how the service learns that a change has finished, and what tends to break.

The rivet-sdk skill in the partner-built Zoom plugin (anthropics/knowledge-work-plugins) describes this as the ISV (independent software vendor) admin automation scenario, which authenticates with server-to-server (S2S) OAuth. Its flow has three steps:

1. The backend receives an internal request to create or update Zoom resources.
2. Rivet endpoints wrap the REST calls.
3. Webhooks confirm the completion state.

So the webhook is what tells her service that the work is complete. The skill lists two risks. One is a missing `accountId` or stale S2S credentials. The other is a mismatch between event and API schemas across versions. Her checklist covers `accountId`, current credentials, and schema versions.